Claude Platform's content moderation guide presents techniques and best practices for applying Claude to moderation tasks. Its scope has two parts: content filtering, and content moderation in general. Like the other four use-case guides from Anthropic (ticket routing, customer support agent, legal summarization, and commerce agent), it is an in-depth guide to building the use case for production.